**An amount of 5: pixels or wheel clicks?**

Wheel clicks. A handler for Claude API computer use that reads the number as pixels will move the view by the wrong distance.

```json
{ "scroll_direction": "up", "scroll_amount": 5 }
```

This input asks for five clicks of the wheel upward at the current cursor position, since no `coordinate` is given. The direction could also be `"down"`, `"left"` or `"right"`, and modifier keys may be added in `text`. The action is `scroll`, a member tool of `computer_toolset_20260801`, and it needs both `scroll_direction` and `scroll_amount`.